# Session State and the Participant Roster in the Zoom Video SDK for Web

The Zoom plugin, a partner-built plugin in Anthropic's knowledge-work-plugins GitHub repository, has a Video SDK skill that includes an events reference for the Zoom Video SDK for Web. In this SDK, an application learns about changes by attaching a handler function to a named event. The function receives a payload, which is the data describing what happened. Handlers are attached with `client.on` and detached with `client.off`:

```javascript
// Register
client.on('event-name', (payload) => { /* handle */ });

// Unregister
client.off('event-name', handler);
```

## The connection

Whenever the connection state of the session changes, `connection-change` fires. Its payload carries a `state` and may also carry a `reason` string. Five states exist. `Connecting` means that an attempt to connect is under way, and `Connected` means that the client has successfully connected to the session. `Reconnecting` follows a lost connection while the client tries again. `Closed` means that the client is disconnected from the session, and `Fail` means that the connection failed.

## The people in the session

Three events describe the roster. Arrivals trigger `user-added`, departures trigger `user-removed`, and a change to a participant property such as name, mute or video triggers `user-updated`. All three deliver an array of `Participant` objects:

```typescript
client.on('user-added', (payload: Participant[]) => {});

interface Participant {
  userId: number;
  displayName: string;
  avatar?: string;
  isHost: boolean;
  isManager: boolean;
  bVideoOn: boolean;
  muted: boolean;
  // ... more properties
}
```

Each `Participant` has a numeric `userId` and a `displayName` string, while the `avatar` string is optional. Four of the fields are booleans: `isHost`, `isManager`, `bVideoOn` and `muted`. The object has further properties beyond the seven shown here.